A science newsletter editor has a small script that drafts weekly space updates, and he has been copying news articles into the prompt so the drafts stay current. He would like the script to find recent information itself and show where it came from.

The web search tool in the Claude API does this. It is a server tool, so Claude runs the search on Anthropic's infrastructure and the cited results come back in the same response. Enabling it takes one entry in `tools`, with the type `web_search_20260209` and the name `web_search`. In the Python SDK with `claude-opus-5-6`:

```python
client = anthropic.Anthropic()
response = client.messages.create(
    model="claude-opus-5-6",
    max_tokens=4096,
    tools=[{"type": "web_search_20260209", "name": "web_search"}],
    messages=[{"role": "user", "content": "What is the latest on the Mars rover?"}],
)
print(response.content)
```

With search as the only tool, the editor's script has nothing to execute.